**Q: First week on this team, and I've been asked to print out the telemetry destinations our Anthropic organization has. We use Go. Where do I start?**

Start with `client.Beta.Organization.TelemetryDestinations.List`, a beta method in the Anthropic Go SDK (anthropic-sdk-go). It calls GET /v1/organizations/telemetry_destinations and returns `*pagination.PageCursor[anthropic.BetaTelemetryDestination]`. When you need one destination and know its ID, use `Get`, which calls GET /v1/organizations/telemetry_destinations/{destination_id} and returns `*anthropic.BetaTelemetryDestination`.

```go
var listParams anthropic.BetaOrganizationTelemetryDestinationListParams
page, err := client.Beta.Organization.TelemetryDestinations.List(ctx, listParams)

var getQuery anthropic.BetaOrganizationTelemetryDestinationGetParams
destination, err := client.Beta.Organization.TelemetryDestinations.Get(ctx, destinationID, getQuery)
```

Here `ctx` is a `context.Context` and `destinationID` is a string. Both methods also return an `error`, so check it before using the result.